`role` and `content` are the two keys of each message dictionary in the `messages` list passed to `client.messages.create()` in the Anthropic Python SDK. The `role` is either `"user"`, for human-written content sent to Claude, or `"assistant"`, for a response that Claude generated. The `content` is the actual text of the message. A single user message looks like this:

```python
{
    "role": "user",
    "content": "What is quantum computing? Answer in one sentence"
}
```